`thread` on a Claude `/v1/messages` request selects message threads, a feature that is eligible for neither HIPAA readiness nor zero data retention (Legacy ZDR or the beta EFS ZDR, Enterprise Frontier Safeguards). The thread's contents are the conversation, the system prompt and the tools. Anthropic holds them in memory, encrypts them under a server-managed key, never writes them to durable storage, and deletes them no more than 1 hour after the thread was last used.